A dance studio's agent moves classes around in an outside calendar service, which it reaches through MCP tools with an OAuth sign-in. Twice now that authorization could not be renewed, and the developer learned of it from annoyed instructors. Her stopgap is a test booking every morning.

Claude Managed Agents (beta) reports this condition directly. The webhook `vault_credential.refresh_failed` tells you when an MCP OAuth credential cannot refresh. Once she subscribes, the failure arrives at her endpoint as a notification, and she can deal with the calendar credential without waiting for a complaint.

As with every Managed Agents webhook, she verifies the signature on each delivery. Deliveries can be missed, so listing sessions on a schedule and checking the idle ones stays part of her monitoring.